**Upgrading to a 5-series model without losing schema-bound replies**

A team that moves a JSON extraction job to a 5-series Claude model can check its target against this list. Haiku has one entry, `claude-haiku-5-5`. Sonnet has `claude-sonnet-5`, `claude-sonnet-5-5` and `claude-sonnet-5-6`, and Opus has `claude-opus-5`, `claude-opus-5-5` and `claude-opus-5-6`. Mythos offers `claude-mythos-5`, `claude-mythos-5-1` and `claude-mythos-5-2`, with `claude-mythos-preview` also qualifying. Fable offers `claude-fable-5`, `claude-fable-5-1` and `claude-fable-5-2`. Each of these models supports structured outputs, which makes the response follow a JSON schema.